# Decision guide: should your Claude Team plan buy usage bundles?

On a Claude Team plan, usage credits pay for use beyond the plan's included limits. A usage bundle is a pre-purchase of those credits at a reduced price. Work through these questions before you commit.

**Do you hold the right role?** Owners and Primary Owners are the people who can purchase discounted bundles on Team plans.

**How much would you save?** The saving reaches up to 30% against standard usage credit rates, and bigger bundles earn bigger discounts. A team with steady, heavy use beyond its limits gains more from a large bundle than from several small ones.

**How much can you buy at a discount?** The Team limit is $3000 worth of discounted bundles per month. Any usage beyond that limit is billed at standard rates, so plan for undiscounted spending if you expect to need more.

**Does the work span several products?** That is no obstacle, since the balance is one pool. It covers Claude, Claude Desktop, Claude Mobile (iOS and Android), Claude Code, Claude Cowork, and third-party products that use your Claude account. You don't need to predict how spending will split between, say, Claude Code and Cowork.

**Are you confident the credits will be used?** This question weighs against over-buying. A bundle purchase can't be refunded, and the date on which a bundle expires varies with your plan and where you live. If demand is uncertain, a smaller bundle puts less money at risk in exchange for a smaller discount.